Wedding guests use a small web app to get a first draft of their toast. Its developer has a `$client` object from the Anthropic PHP SDK ready and wants the draft to arrive bit by bit, but is guessing at the method name and at how to spell the output limit argument.

In v0.5.0 and later of the SDK, the method is `createStream` on `$client->messages`. Arguments are passed by name in camelCase, so the limit is `maxTokens`:

```php
$stream = $client->messages->createStream(
    model: 'claude-opus-5-6',
    maxTokens: 64000,
    messages: [
        ['role' => 'user', 'content' => 'Draft a two-minute toast for my sister'],
    ],
);
```

The returned `$stream` is iterated with `foreach` to receive events. On v0.4.0 or earlier, which took one `$params` array, this form fails with `Unknown named parameter $model`.